A 403 with error `insufficient_scope`, carrying the fields `required_scopes`, `missing_scopes` and `your_scopes`, signals that a token lacks scopes a route needs. A 401 with `unauthorized` means no access token was provided, and a 401 with `invalid_token` means the token lookup itself failed with a 401 because the token is invalid or expired. Remaining errors go on to Express:

```javascript
if (error.response?.status === 401) {
  return res.status(401).json({
    error: 'invalid_token',
    message: 'Token is invalid or expired'
  });
}
next(error);
```

These responses come from `requireScopes`, the example middleware in the Authorization Patterns reference of the Zoom plugin for Claude.